**Would "always use a workflow run" be a fine system prompt for my Claude Managed Agents agent? Seems simplest.**

No. Every agent in a workflow run uses tokens, so the prompt should name both the tasks that need a run and those that don't. A workflow run is the background execution of a program that the agent writes to run many agents in phases, available when `workflows` is enabled on the beta `multiagent_20261001` type (not on Amazon Bedrock). A contract-review agent uses this `system` prompt:

```text
You review contracts. When you're asked to review more than a few contracts, start a workflow run that reads them in parallel and combines the findings. Review one or two contracts yourself, without a run.
```

The second sentence sets the trigger, and the third keeps small requests out of runs. Swap in the large and small tasks of your own domain.